Claude for Foundation Models is licensed under Apache 2.0, and its copyright notice reads "Copyright 2026 Anthropic PBC". The package, imported in Swift as `ClaudeForFoundationModels`, lets an app use Claude as a server-side language model through Apple's Foundation Models framework. It is a beta that targets the OS 27 betas, and it is provided as is.